**I'm writing error handling for our Claude API client. Listing models is a simple read, so are there any particular failures I should plan for?**

Yes. The List Models endpoint, `GET /v1/models`, has two specific error codes: `claude_code_key_creator_not_member` and `organization_on_hold`. Both arrive with HTTP status 400, which means that the status alone can't tell them apart. Read `error.details.error_code` in the response body to see which one you received.

Those two are not the complete set of possible failures. Like any Claude API method, List Models can also return the general HTTP errors, so keep your generic error handling in place alongside the two specific cases.